An HR business partner at a furniture maker gets a message from a plant director saying the company is about to make its first hire in Portugal. He has Anthropic's employment-legal plugin from the claude-for-legal repository installed, and he wonders which of its workflows fits an announcement like that.

The skill that fits is `expansion-kickoff`. Its description says to use it when someone says "we're hiring in [country]", "expansion to [country]", or "first hire in [country]". The director's message matches the third phrase almost word for word. Each of those phrases signals international expansion planning for a new country, which is what the skill starts: it gathers intake, frames the EOR (employer of record) vs. entity question, drafts cross-functional questions, surfaces country-specific flags and creates a tracker. The results are drafts for an attorney to review.